**How large can a request to the plugin endpoints be? Also, is a 409 related to size?**

The Plugins API for Claude Enterprise accepts a request body of up to 200 MB when you upload a plugin or version, and up to 32 MB for marketplace validation. A body over its limit returns `413`.

A `409` has nothing to do with size. It signals a conflict, with three possible causes: a name is already taken, a version's `content_scan` field reads `processing` because its scan hasn't finished, or a conflicting upload is in progress. Where the error includes `error.details.error_code`, values such as `plugin_name_taken` and `scan_pending` tell you which cause applies.